Brokers send Elena's fund more sale documents than her two-person team can read closely. Most of the companies fall outside what the fund buys, and she wants a fast first cut that leaves a short written record.

The deal-screening skill in the Private Equity plugin for Claude quickly screens inbound deal flow against the fund's investment criteria. The materials it handles are CIMs (confidential information memorandums), teasers, and broker materials. It works in three steps: it extracts key deal metrics, runs a pass/fail framework, and outputs a one-page screening result.

Because the test is the fund's own investment criteria, the outcome reflects what Elena's fund is looking for. She gives the skill an incoming teaser or CIM, reads the single page it produces, and sees whether the deal passed or failed.